`strict: true` on a Claude API tool, like the structured outputs feature, causes the API to compile your JSON schema into a grammar that is cached separately from message content. Those cached schemas do not get the same protections for protected health information (PHI) that prompts and responses get. Keep PHI out of the schema definition entirely: out of property names, `enum` values, `const` values, and `pattern` regular expressions. Patient-specific information belongs only in message content, where HIPAA safeguards protect it.